An engineering lead whose team already handles everyday tasks with Anthropic's coding tool asked a colleague what the hands-on sessions at Anthropic's London developer event had covered, and whether any companies had featured.

At Code w/ Claude London 2026, the workshops ranged from going beyond the basics with Claude Code to optimizing thinking budgets and effort levels across Anthropic's models. The first of these topics matches a team past the beginner stage.

Customers were part of the picture too. In its May 26, 2026 recap, Anthropic said it demonstrated how Anthropic itself and customers like Spotify, Base44 and Legora were already recapturing a particular experience: going directly from an idea to a running program. That was the theme of the keynote by Boris Cherny, Head of Claude Code.